A party that receives a cease-and-desist letter has more than one date to watch. The sender names a date, the recipient needs an internal date by which to decide, and the law or a contract may impose others, such as a statute of limitations on an underlying claim, a contractual cure period or a timeline specific to the forum. Sorting dates into these three groups is the job of the deadline triage step, Step 5 of receive mode in the `/ip-legal:cease-desist` skill from Anthropic's claude-for-legal ip-legal plugin.